Intercompany reconciliation is described by the `reconciliation` skill in Anthropic's finance plugin (anthropics/knowledge-work-plugins) as reconciling balances between related entities to ensure they net to zero on consolidation. Its process has five steps: pull intercompany receivable/payable balances for each entity pair, compare Entity A's receivable from Entity B to Entity B's payable to Entity A, identify and resolve differences, confirm that all intercompany transactions have been recorded on both sides, and verify that elimination entries are correct for consolidation.